A team that deploys with Kustomize may find no command of its own for a step in removing a Claude Enterprise MCP tunnel install. In that case it uses the Helm instructions, as do Argo CD and other `kubectl apply` users. Those Helm commands assume `values.yaml` and an install called `mcp-tunnel`, so a differently named install swaps in its own name everywhere. On Docker Compose, change into that install's deployment directory before running anything. Individual steps can override these defaults.